A developer of a travel-booking agent builds an admin panel with two checkboxes for where a stored key may be inserted. Unticking both produces a 400, and so does the panel's habit of serializing unset values as `null`.

Both errors are expected in Claude Managed Agents vaults (beta). An `environment_variable` credential uses `injection_location`, with booleans `header` and `body`, to decide where the real secret replaces the sandbox placeholder in outbound requests. At least one location has to remain enabled, so any create or update whose result disables both is rejected with a 400.

An explicit `null` also returns a 400, with the message "omit the field instead". This holds for the whole object and for either field. The panel should require one ticked box and drop unset keys from its payload, sending `{"header": true}` rather than `{"header": true, "body": null}`.